**The agent went quiet. Status reads `idle` and the stop reason mentions a budget. Did my Claude Managed Agents session crash?**

It didn't crash. `idle` with `stop_reason: budget_reached` means the session reached its session budget, the optional spend ceiling set when it was created. The platform keeps a running total of what the session consumes at public list rates, called its list cost, and it stops issuing new model requests once that total reaches the cap. The session is paused, which is different from `terminated`, the irreversible end state. Its conversation history and its sandbox are both preserved. Change the budget's cap or remove the budget, and the paused work picks up automatically.